`https://login.microsoftonline.com/<TENANT_ID>/oauth2/v2.0/token` is the Microsoft Entra endpoint used in the first hop of Claude API authentication from an Azure Kubernetes Service (AKS) pod under Entra Workload Identity. The pod redeems its Kubernetes-projected service account token there, using a federated `client_credentials` grant, and receives an Entra-issued access token. In the second hop, the pod gives that Entra token to the Anthropic SDK as the identity token. Anthropic's federation rule evaluates the Entra-issued token and never sees the projected file.